For interacting with TeamCity CI/CD (continuous integration and delivery) from Claude, the Claude plugin marketplace on claude.com lists an agent skill that does its work through `teamcity`, the command-line tool. The listing describes it as an "Agent skill for interacting with TeamCity CI/CD using the teamcity CLI." That plugin is called TeamCity CLI.